**Worked example: a pulse day record when the downtime export is missing**

The claude-for-manufacturing plugin, in Anthropic's claude-plugins-official repository, stores plant history as pulse day records. Its `morning-plant-pulse` skill writes one record per site per production day, and later runs read them back to draw the trend panel on the Operations Command Center dashboard. The contract for this record illustrates it with sample YAML for two days at a site named Fairview: 30 August 2026, which is complete, and 31 August, when the downtime export did not land. An excerpt from the second day follows.

```yaml
record_key: Fairview_2026-08-31
data_complete: false
gaps: ["downtime export did not land; availability, OEE and downtime not computed"]
oee: null
availability: null
performance: null
quality: 0.981
downtime_by_reason: null
downtime_minutes_total: null
uncoded_share: null
loss_usd: { scrap: 380.00, downtime: null, currency: USD }
data_problems_count: 6
```

The missing export is named in `gaps`. OEE (overall equipment effectiveness), availability, performance, the downtime breakdown, the downtime total, the uncoded share and the downtime loss are all null rather than 0.

For each null metric, the reader leaves a gap in the chart and a blank in the table. The label is *not computed*, and the reason comes from `gaps`. The contract forbids showing such a value as 0 or as 1.0.

One failed export does not erase the day. Quality could still be computed, so the trend has a point for quality on 31 August while OEE and downtime show gaps.

The last line of the excerpt is present even on this partial day because `data_problems_count` is a required integer. It carries the count from the numbered data-problems table, which covers classes 1–5 and 8.